**Beta Files namespace reference for all eight SDKs**

The beta namespace gives access to Files API features that are in beta. Each Anthropic SDK names it and accepts betas in its own way:

| SDK | Beta namespace | Betas go in |
| --- | --- | --- |
| Python, TypeScript, Ruby | `client.beta.files` | `betas` |
| C#, Go | `client.Beta.Files` | `Betas` |
| Java | `client.beta().files()` | `.addBeta()` |
| Rust | `client.beta().files()` | `.add_beta()` |
| PHP | `$client->beta->files` | `betas` |

The PHP classes for this namespace are in `Anthropic\Beta`.